**Does choosing another inference provider replace the Anthropic contract?**

Moving inference to a provider such as Amazon Bedrock or a compatible gateway puts inference usage under the customer's agreement with that provider, but use of the Claude Desktop application stays covered as before. Unless both the customer and Anthropic have agreed to something different, what keeps applying to the app in Claude Desktop on third-party (3P) mode is the customer's existing commercial agreement with Anthropic.